**Troubleshooting extended thinking requests on the Claude API**

Extended thinking is the deprecated Messages API mode set with `thinking.type: "enabled"` and a token budget in `budget_tokens`. The entries below cover common failures.

**A 400 error appears after a model upgrade.** Claude 4.7 and later reject extended thinking. Migrate the request: take out the budget, use `"adaptive"` as the `thinking` type, and choose an effort level.

**A request that forces a tool call returns an error.** Forced tool calls are incompatible with extended thinking. The request cannot both force a call and have extended thinking enabled.

**Claude does not think between tool calls.** On the models that support extended thinking, such as Claude Haiku 4.5 and Claude Opus 4.5, a budget alone does not provide this. Under extended thinking, thinking between tool calls needs a beta.

**Cached messages keep missing.** Compare `budget_tokens` across the requests in the conversation. A change in the budget from one request to the next causes cached messages to miss. Fix one value and reuse it for the whole conversation.

**A cache pre-warming request does not work.** Pre-warming relies on a request whose `max_tokens` is 0, and such a request cannot carry a budget. The two features cannot be combined.

**Requests with very large budgets time out.** When the budget exceeds 32,000 tokens, send the work through batch processing.